A subtitle-translation tool feeds Claude a film scene by scene. Having learned that the server remembers the system prompt, its Python developer plans to strip follow-up calls down to the new lines alone.

That goes too far. A message thread (Claude API beta) keeps `system` and `tools` from its create request. Fixed fields, such as `model`, `thinking` and `output_config`, must be sent again on every request with their original values. One shared dictionary keeps them aligned:

```python
import anthropic

client = anthropic.Anthropic()
fixed = {"model": "claude-opus-5-6", "betas": ["message-threads-2026-08-12"]}

first = client.beta.messages.create(
    **fixed,
    max_tokens=1024,
    system="Translate subtitles into Spanish.",
    messages=[{"role": "user", "content": "Scene 1: We leave at dawn."}],
    thread={"type": "create"},
)
second = client.beta.messages.create(
    **fixed,
    max_tokens=1024,
    messages=[{"role": "user", "content": "Scene 2: The boat is gone."}],
    thread={"type": "continue", "previous_message_id": first.id},
)
```

A changed value returns a 400 `thread_fingerprint_mismatch`. The SDK thread helper, `client.beta.messages.thread(...)`, resends the fixed fields each turn itself.